An engineer tuning prompts for Claude Fable 5.2 or Claude Mythos 5.2 may want wording that addresses early stopping, approvals, progress updates or subagents, and may also need to know which change to make first. Claude Platform has one guide for this. It adds advice on effort, code ownership, built-up caution, reports and refusals, and instructions and harnesses written for earlier models, and it sets the order for applying all of it. The guide is "Prompting Claude Fable 5.2": `https://platform.claude.com/docs/en/build-with-claude/prompt-engineering/prompting-claude-fable-5-2.md`.